How a past matter ended helps calibrate the risk framework for the matters that come later. For that reason, one skill in Anthropic's claude-for-legal repository ranks the outcome above every other data point that a litigation portfolio produces. It records outcomes structurally at closing, aiming for a record that can be used and not one that is only stored. This reasoning belongs to the matter-close skill of the litigation-legal plugin.